**Access from the Gulf states, Türkiye and nearby locations**

A consultant who travels among Saudi Arabia, the United Arab Emirates, Qatar, Kuwait, Bahrain and Oman stays within places where Anthropic's assistant is accessible. Israel, Palestine, Lebanon, Jordan and Iraq are covered as well, and Turkey appears as Türkiye (Turkey). These Middle Eastern entries come from "Where can I access Claude?", the Claude Help Center's list of locations with access to Claude.